**Decision guide: which update type answers your question?**

Organization setting changes reach the Compliance API feed (`GET /v1/compliance/activities`) as entries in the `updates` array of a `ClaudeOrganizationSettingsUpdated` activity. To find a particular change, match on the entry's `type`. Every type in this guide has a `current_value` and a `previous_value` that are boolean or null.

If the question is about Artifacts, decide which of three settings you mean:

- For publishing, match `artifact_publishing_enabled`.
- For external sharing, match `artifact_external_sharing_enabled`.
- For presence, match `artifact_presence_enabled`.

If the question is about sharing skills in Claude.ai, there are again three candidates:

- The skill sharing setting itself is `claude_ai_skill_sharing_enabled`.
- Organization-wide sharing is `claude_ai_skill_sharing_org_enabled`.
- Group-based sharing is `claude_ai_skill_sharing_group_enabled`.

When you want to know whether security scanning of skills and plugins was turned on or off, look for `claude_ai_skill_plugins_scanning_enabled`. It begins with `claude_ai_skill_` like the sharing types, but it tracks scanning and covers plugins as well.

For Claude Science, two switches have names that are easy to guess wrong. A change to the SSH hosts setting is typed `claude_science_ssh_hosts_enabled`. A change to the scientific model endpoints setting of the standalone desktop app is typed `claude_science_scientific_model_endpoints_enabled`, with both "science" and "scientific" in the name.

Note the prefixes when you write filters. The Artifact types start with `artifact_`, so a filter that keeps only types beginning with `claude_` drops all three of them.